**I run Claude Code in `bypassPermissions` mode, so I assume nothing can ever prompt me. Does that mean Claude can always message my sessions on other machines without asking?**

No, one setting adds a prompt even in that mode. Put this in your Claude Code settings:

```json
{
  "isolatePeerMachines": true
}
```

With `isolatePeerMachines` on, Claude Code holds any message that Claude sends with its `SendMessage` tool to a session beyond the current machine, meaning a cloud session or a Remote Control session on another computer, and asks for your explicit approval before it leaves. `bypassPermissions` skips ordinary permission prompts, but this approval request still appears.